**We use Claude through Google Cloud. What does the sender look like on a flagged message?**

I expected a user ID and email, or an API key ID, in our Safety Case data.

**Answer:** Those belong to the sender types on Claude Platform. On Claude Models on Google Cloud (Anthropic managed), a message read from the Safety Cases API (beta, part of the Compliance API) gives the recorded sender in `actor` as a `federated_actor`. It names the Google Cloud caller through two fields. `subject` contains the identifier of the caller, and `provider.project_number` contains the number of the project. If Anthropic recorded no sender, `actor` is `null`. To learn which person wrote the prompt, check your own logs of message IDs.